Column widths of typically 12-15 characters, numbers aligned to the right, and text and headers aligned to the left give a data pack workbook its clean, minimal appearance. On every data tab, the top row and the first column are also frozen. Claude receives these layout instructions in the presentation step that ends the workbook-building phase of datapack-builder, a skill in the investment-banking plugin of the anthropics/financial-services GitHub repository.